**Example: `anthropic/maxResultSizeChars` in a `tools/list` entry**

`anthropic/maxResultSizeChars` goes inside the `_meta` object of a single tool's entry in a Model Context Protocol (MCP) server's `tools/list` response, and its value is a number of characters. In the entry below, a tool called `get_schema` asks Claude Code to raise its result size threshold from the default 50,000 characters to 200,000:

```json
{
  "name": "get_schema",
  "description": "Returns the full database schema",
  "_meta": {
    "anthropic/maxResultSizeChars": 200000
  }
}
```

Claude Code honors values up to a hard ceiling of 500,000 characters.